`disableSideloadFlags` is a managed setting in Claude Code that an administrator can use to reject three ways of loading plugins: the `--plugin-dir` flag, the `--plugin-url` flag, and folders named in the `CLAUDE_CODE_PLUGIN_DIRS` variable. On rejection, Claude Code prints that the flag is disabled by your organization's managed settings. It does not start, and the exit code is `1`.